Linked Google Cloud projects give an Anthropic organization coverage of two platforms in the project: Claude Models on Google Cloud (Anthropic managed) and Claude Models on Google Cloud (Google managed). Linking happens in Anthropic's Verification Portal and proves that the organization administers the project. Programs that the organization is already approved for can apply once the link exists, so only projects that should have those programs ought to be linked. Approval for each program remains a separate requirement, and a program works only on platforms that offer it.